External Storage is the Admin API's registration of a customer-owned bucket for Enterprise Frontier Safeguards (EFS, beta on Claude Platform). Moving an Amazon S3 bucket to another KMS key means deleting and recreating that registration. For IAM roles created with your own tooling, the order is:

1. Delete the External Storage.
2. Let every role except `media-erasure` use the new key.
3. In the new key's policy, let Amazon S3 call `kms:GenerateDataKey`.
4. Set the bucket's default encryption to the new key, named by key ARN.
5. Register the bucket again and activate it.